The `claude_*_viewed` activity types in the Compliance API Activity Feed, `claude_chat_viewed` among them, are emitted according to how each Claude app loads content. Their volume therefore cannot serve as a test of whether an export is complete. A time span may contain chat messages and zero `claude_chat_viewed` activities without any data being lost. Completeness rests on a correctly paginated traversal of the feed, combined with an overlap or reconciliation pass.